About an hour is the window within which Anthropic loses the ability to decrypt protected data after an organization disables its own encryption key. The data affected is the stored Claude data that was encrypted with that key. This timing describes customer-managed encryption keys (CMEK), the feature that has Anthropic encrypt certain data at rest with a key kept in the customer's cloud key service.